**I'd like to log the countdown that Claude sees under a task budget. Can I read it from anywhere?**

You can't, because it is visible to the model alone. With the Claude API's task budgets beta (header `task-budgets-2026-03-13`), the server injects a marker throughout the conversation that states how many tokens are left in the current agentic loop. The marker updates while a model such as `claude-opus-5-6` produces thinking, tool calls and output, and while it processes tool results. None of this reaches your client. Responses carry no remaining-budget field, the `usage` object holds no `task_budget` information, and the SDK offers no accessor. For logs, add up token usage over the requests in your loop, keeping in mind that this sum may differ from the model's figure.